**Setting up a traffic experiment without a terminal**

Jonas, a QA analyst, needs to try a Model Context Protocol (MCP) server at a steady pace and then at rising pressure. He would rather fill in a form than memorise flags.

The load test panel in the MCP Inspector web client is that form. It loads either the selected tool or a scenario (a mix of calls) that he pastes in. He sets the concurrency, the rate, the duration or request count, and a warm-up. Leaving the rate empty means as fast as possible. A steady run might use 10 calls in flight at 40 calls per second for 6 seconds, after a 1-second warm-up.

For rising pressure, Jonas enters comma-separated **Steps**, such as concurrency 2, 4 and 8. This runs stepped load, which can step by concurrency or by rate. Then he chooses **Start**.